# Decision guide: SSH hosts and Claude Desktop v6.6395.0

This guide is for administrators whose people run Code sessions on SSH hosts. Claude Desktop v6.6395.0 (2026-11-17) bundled Claude Code 2.1.326 and supported SSH host launcher contracts 1 (sessions) and 2 (plugin commands). v6.6395.1 (2026-11-18) listed the same values and had no user-facing changes.

**Are you on a third-party deployment?**

If not, one change concerns SSH passwords: Code began remembering admin restrictions on saved SSH passwords and the built-in browser from an earlier launch. They hold while your organization's settings load or can't be reached. Third-party deployments didn't get this change.

If you are, work through three more questions.

**How is your configuration delivered?** When `remoteFileDownloads` (beta) is unset, it now allows all but blocked file types from SSH hosts and WSL in Code. It stays `limited` under device policy for the app, a configuration server, Admin Console or managed Claude Code settings. A script-installed file doesn't keep it that way, so set `limited` in that file if you want the limit.

**Does an `mcp_tool` hook call a `managedMcpServers` server on the person's computer?** SSH sessions began skipping such a hook, leaving only the usual permission check. You can keep the hook by setting the tool's exact name to `allow` in the server's `toolPolicy`. The cost is that Cowork and Chat stop asking for that tool.

**Are the hosts Linux?** If the app closes in a crash, an update or similar and Claude Code ends mid-task, the app restarts it on next reaching the host. Work goes on in the saved permission mode with nobody at the computer. Tell people that a normal quit prevents this.